Before a weekly meeting, Sofia, a product manager, wants the latest discussion on a Jira Cloud ticket and a way to post her summary back from a script.

The jira-api skill in Anthropic's claude-tag-plugins repository covers this with the comment endpoints. `GET /rest/api/3/issue/{keyOrId}/comment` lists comments in pages, under `.comments`. The `orderBy` param takes `created` or `-created`, and `expand=renderedBody` is also accepted.

She adds her summary with a `POST` to the same path. The body is written in Atlassian Document Format (ADF), Jira's JSON text tree, and the documented request also carries a `visibility` object naming a role:

```
POST /rest/api/3/issue/{keyOrId}/comment
{"body":<ADF>, "visibility":{"type":"role","value":"Developers"}}
```

To read, edit or remove a single comment she uses `GET/PUT/DELETE /rest/api/3/issue/{keyOrId}/comment/{id}`. When she already knows several IDs, `POST /rest/api/3/comment/list` with `{"ids":[...]}` fetches them together.